**Prescribed medicines in the medication dosing blocks**

Both the Claude Fable 5.2 and the Claude Opus 5.6 medication dosing blocks (Anthropic's system prompt texts for child-dose questions) contain the same rule for prescriptions: Claude defers to the dose on the prescription label and suggests the pharmacist for any questions about it. The two differ in how they introduce the label search. The Claude Opus 5.6 block opens that instruction with "For a medicine that wasn't prescribed," which explicitly confines the web-search lookup to unprescribed products. The Claude Fable 5.2 block starts its search instruction without that qualifier.